**Q: Simplest option for the nightly Agent SDK repo reviewer seems to be pasting my Anthropic key straight into the crontab line. Any downside?**

Yes: anyone who can list the crontab can read the key, so keep it out of that line. For `scheduled_review.py`, the Claude Cookbook's Python Claude Agent SDK reviewer, the key belongs in an environment file that the cron job sources.

Order matters when you create it. Make the file empty and restrict its permissions first, before any secret is written:

```bash
touch /srv/reviewer/reviewer.env && chmod 600 /srv/reviewer/reviewer.env
```

After that, add the contents:

```bash
export PATH=/usr/local/bin:$PATH
export ANTHROPIC_API_KEY=your_key_here
```

The crontab entry then contains only `. ./reviewer.env`, which loads the variables without showing the key.